If reports from Claude Fable 5.2 read in a clipped, stop-and-start way, scan the prompt for rigid constraints. The model sticks closely to style instructions, so something like "one instruction per sentence, in 20 words or fewer" can be responsible. Strip out any style rule that has outlived its purpose. With those gone, add Anthropic's system prompt text for readable final reports, which is titled "Communicating clearly."